Before recommending a new code-scanning product, a consultant who advises small software companies always asks the same thing: have real teams used it, and did the vendor learn anything from them?

For Claude Security, Anthropic's product that scans a codebase, validates findings and generates targeted patches, there was a preview with hundreds of teams. Anthropic says it drew lessons from those teams in three areas. The first is detection quality. The second is getting from finding to fix faster. The third is turning scans into ongoing coverage.

The consultant can hear these lessons in Anthropic's on-demand webinar "Claude Security: Putting Claude to Work for Defenders", which lists "What we learned in preview" among its topics. In her notes to clients she records the figure as Anthropic gives it, hundreds of teams, and attributes the lessons to Anthropic.